# Briefing: the limits of the floor view in Claude for Manufacturing

Anthropic's Claude for Manufacturing plugin includes a skill called daily-production-report. Its floor view redraws the plant's floor as a schematic and places each machine's numbers where the machine stands. The main figure is OEE (overall equipment effectiveness), which has three components: availability, performance and quality. The skill's reference file, `floor-schematic.md`, sets these limits on the view.

**Display.** The schematic has no click-through detail and no per-machine trend. A reader who wants a machine's three OEE components finds them in the OEE table, which stays below the schematic and covers every machine.

**Timing.** There is no live status. The view shows the state at the last export and prints the line *"State as of the last export, [timestamp]. Not live."* A schematic that looks live and is really a day old is one of the errors the design is meant to prevent. A related error is a machine with no export row being drawn red at 0% OEE, which a meeting would read as a breakdown. Such a machine appears in neutral grey as *no data*.

**Input.** DWG and other CAD files are not accepted, so the skill instructs Claude to ask for a PDF or image export. Each layout holds one floor. When a drawing shows several floors, setup goes one floor at a time, and only the main floor is supported.

**Change.** A revised drawing is not re-read automatically. If the floor changes, the plant goes through a new setup turn, the `Layout version` goes up by 1, and the layout is confirmed again.